**Q: I assumed `claude plugin enable` and `claude plugin disable` always write to my user settings unless I say otherwise. Is that right?**

It isn't. Neither of these Claude Code shell commands defaults to `user`. When you omit `--scope`, they check your settings files in the order local, project, user, and act on the first scope that mentions the plugin. A plugin mentioned in both local and user settings therefore resolves to local.

To choose the settings file yourself, pass `-s, --scope <scope>` with `user`, `project`, or `local`:

```bash
claude plugin enable formatter --scope project
```

If you name a scope where the plugin isn't declared, the command either writes an override there or fails, depending on whether that scope takes precedence over the declaring one.